# How to switch models inside a Claude Code session

The `/model` command changes the Claude model from within a running Claude Code session. It is the easiest method available, and the steps are the same in Claude Desktop and in the terminal.

1. **Start a session.** In Claude Desktop, open the "Code" tab. In a terminal, run:

   ```
   claude
   ```

2. **Open the menu.** Type `/model` to bring up an interactive list of models.

3. **Pick a model.** The change takes effect immediately once you make a selection.

4. **Confirm the result.** Run `/status`, which reports the model currently in use and can be run whenever you want to check.

As an example, suppose a developer is working in Claude Desktop's "Code" tab and wants to move to a Fable model. Claude Code supports three of them: Fable 5.2, whose model ID is `claude-fable-5-2`, Fable 5.1, whose ID is `claude-fable-5-1`, and Fable 5, whose ID is `claude-fable-5`. The developer types `/model`, chooses the model from the menu, and then runs `/status` to verify which one is active.

Claude Code has two other ways of selecting a model, the `--model` flag given at launch and the `ANTHROPIC_MODEL` environment variable. Both of those apply to terminal sessions, so the developer working in Claude Desktop relies on `/model`.